`relayorb` is a component included in the RelayOrb plugin for Claude, which is listed in the Claude marketplace. Its listed uses are four: setting up RelayOrb model routes, configuring app rates and spending limits, diagnosing reservations that are being held, and recording or replaying a local MCP server that uses stdio.